**Nobody claims this token on our tunnel. Can I revoke it and move on?**

*I'm an Owner in Claude Enterprise, going through an MCP tunnel's page against our engineer's list.*

Revoke it, but don't stop there. A certificate or token is unknown when no cluster or host uses it and no Owner recognizes it. The Owner revokes an unknown item and then follows the response to a compromised MCP tunnel, which shuts the tunnel down and replaces it.

Certificates have one exception. When a running proxy might still serve an extra certificate authority (CA), such as one left from an unfinished replacement, and its fingerprint was never recorded, revoke no certificate on the tunnel and contact your Anthropic account team. The compromise response applies whether or not you revoked.